**Our tech lead said the deployment should use a "service account key" for Claude. Is that some separate kind of credential, and can any of us make it?**

It's a type of Developer API key, the secret that lets code call the Claude API. What defines it is the **Linked account** setting in the Claude Console's **Create key** dialog, which says who the key acts as. When that setting is a service account, the key is a service account key and acts as that account instead of as a person.

Not everyone can make one. Only organization admins can pick a service account when creating a key. If you aren't an admin, ask one to create it for the deployment.